# Nested structure of a Claude Messages API event stream

A streamed reply from the Claude Messages API can be read as two layers: message events on the outside and content block events on the inside. The stream is requested by putting `"stream": true` in the request body, which turns the response into Server-Sent Events (SSE). Anthropic's cURL example does so with `"model": "claude-opus-5-6"` and `"max_tokens": 64000`, where its non-streaming counterpart uses 16000.

Each event in the example consists of an `event:` line with a name and a `data:` line of JSON whose `type` matches that name.

## Outer layer

`message_start` comes first and contains the message `id`, a string of the form `msg_...`. Near the end, `message_delta` reports why the message stopped and how many output tokens it used:

```
event: message_delta
data: {"type":"message_delta","delta":{"stop_reason":"end_turn"},"usage":{"output_tokens":12}}
```

`message_stop` follows it, with no data beyond `{"type":"message_stop"}`.

## Inner layer

Between those ends sits a text block. It starts empty, gains text through deltas of type `text_delta`, and then closes:

```
event: content_block_start
data: {"type":"content_block_start","index":0,"content_block":{"type":"text","text":""}}

event: content_block_delta
data: {"type":"content_block_delta","index":0,"delta":{"type":"text_delta","text":"Hello"}}

event: content_block_stop
data: {"type":"content_block_stop","index":0}
```

Putting the layers together gives the example's order of six event types: `message_start`, `content_block_start`, `content_block_delta`, `content_block_stop`, `message_delta`, `message_stop`. Two of the six have a `delta` object, with different contents: text in `content_block_delta`, and the stop reason in `message_delta`.